**Q: Self-hosted Agent Proxy for Claude Code, running in Kubernetes. `doctor` fails on its update-host line. Problem?**

That failure is expected when the pod can't reach `downloads.claude.ai`, so the update-host line failing for that reason isn't a sign of a broken proxy. In Kubernetes, `claude self-hosted-agent-proxy doctor` is run inside the proxy's container, so confirm that this is where you ran it. To see whether the Agent Proxy key is accepted, read the `API:` line, which should end in `answered and took the agent proxy key`.